A script that tries to reach an outside web service, or to install a library while it runs, will not work as part of an Agent Skill on the Claude API. Both restrictions come from the place where Skills execute, the code execution container: networking is unavailable there, and the set of packages is limited to those already installed. Authors of custom Skills need to write their code against the pre-installed packages.